**Connecting Anthropic's webhook to a Modal app**

The real `whsec_...` webhook secret is issued only after a URL is registered, and the URL exists only after deployment. The Modal demo in `anthropics/claude-quickstarts` therefore starts with a placeholder for `ANTHROPIC_WEBHOOK_SECRET`. Running `modal deploy modal_sandbox_webhook.py` yields a `*.modal.run` URL, which goes into the Console under Manage -> Webhooks for `session.status_run_started`. The workspace must be the one holding the environment. The final step overwrites the Modal secret `self-hosted-sandboxes-secrets`:

```sh
modal secret create self-hosted-sandboxes-secrets \
    ANTHROPIC_WEBHOOK_SECRET='whsec_...' \
    ANTHROPIC_ENVIRONMENT_ID='env_...' \
    ANTHROPIC_ENVIRONMENT_KEY='sk-ant-oat...' \
    --force
```